**I keep getting `marketplace_validate_deadline_exceeded` when I validate my zipped marketplace. I was told it's a retry-later code, but three retries gave the same result. What's going on?**

Retrying later is the right first step for that `manifest_error_code`, but it isn't guaranteed to clear. `marketplace_validate_deadline_exceeded` can recur when the plugin sources outside the marketplace are too many or too large. Validate Plugin Marketplace Archive (`POST /v1/organizations/plugin_marketplaces/validate_archive`, in the Plugins API for Claude Enterprise organizations) fetches such outside sources from GitHub as part of the check.

If the code keeps returning, look at how many external sources your `marketplace.json` refers to and how big they are. Space out further attempts, because the two validation endpoints share 10 requests per minute per organization.